**Tracking an investigational drug's evolving safety profile**

Two kinds of evidence feed the oversight of an investigational drug's changing safety profile under an FDA draft guidance. One is the cumulative count of serious adverse events from every trial in the development program, evaluated at appropriate intervals. The other is any further important safety information available, with epidemiological findings and results of animal or in vitro testing given as examples. "Safety Assessment for IND Safety Reporting," the draft guidance quoted in the protocol template of the clinical-trial-protocol skill (anthropics/healthcare on GitHub), says this evaluation should fall to the sponsor's safety assessment committee.